A trainee accountant has been handed a transaction hash and nothing else. He cannot tell whether the money went out to a supplier or came in from a customer, so he doesn't know which kind of document to close.

With the `tres-invoice-bill-matching` skill from the TRES Finance plugin for Claude Code, he doesn't have to say. After Claude fetches the transaction from TRES and picks the relevant sub-transaction (one of the transaction's `children`), it reads that sub-transaction's `balanceFactor` field, whose sign sets the direction of the match. A negative `balanceFactor` means an outflow, so Claude looks for a bill to close in the connected ERP. A positive `balanceFactor` means an inflow, so Claude looks for an invoice to close. The ERP can be Xero, QuickBooks Online or NetSuite.